Customers of a home-brewing supply shop rarely ask tidy questions. One writes, "My stout stopped bubbling on day three, my garage is cold, and I swapped yeasts. Did I ruin it?" The shop's developer is comparing large language models (LLMs) and is tired of mapping every possible phrasing to a canned reply.

Two considerations favor Claude over other LLMs for this support chat. One is a priority on natural, nuanced conversation: Claude's language understanding allows context-aware exchanges that feel more human-like. The other is a steady flow of complex, open-ended queries. Claude can handle a wide range of topics and inquiries without scripted responses and without extensive programming of permutations of user utterances.

Building on Claude Platform, the developer drops the phrasing map and instead gives Claude the shop's product information and the tasks it should perform.